**Labeled examples needed for Claude to classify support tickets: dozens, or a giant dataset?**

Dozens. Claude is a pre-trained model, and it can classify tickets effectively with just a few dozen labeled examples, meaning tickets already marked with their correct category. Traditional machine learning sits at the other extreme, since its processes require massive labeled datasets. The gap shows up in data preparation, where Claude significantly reduces both the time and the cost. Having limited labeled training data is in fact one of the key indicators that a large language model such as Claude suits the classification task better than a traditional approach.